**`"resumption": {"type": "enabled"}` makes a token possible, not certain**

Setting `"resumption": {"type": "enabled"}` in the `params` of a Claude Message Batch request turns on the Resumable Messages beta for that request, but a resumption token doesn't always follow. The request can stop early and return no token. Refusals are a definite case: a refusal in a batch never carries a resumption token. A token is available when `stop_details.resumption` is present with `type` `available`.